Some experimental features and new model capabilities can be used on Claude Platform ahead of their arrival in the standard API. A developer who wants that early access, for example to define reusable, versioned agents with Claude Managed Agents while the feature is in beta, gets it through a beta header. In the Managed Agents example, the required value is `managed-agents-2026-04-01`.